`file.upload` is a Claude for M365 OpenTelemetry span emitted once for each uploaded file, with SpanKind `CLIENT`. It is a root span of its own and does not sit under `agent.query`, the root span of a user turn. To tie it to a turn, match on `session.id` and timestamp. The add-in sends it with either sign-in, but `user.email` is present only with a Claude account or Claude for Government sign-in. If the task pane closes during an upload, that upload's span is not sent.